**My teammate built a custom Agent Skill and uploaded it with the Skills API. Does she have to share it with me somehow, or do I upload my own copy?**

If you both belong to the same workspace, neither step is necessary. On the Claude API, custom Skills are shared workspace-wide, so every member of the workspace can access what has been uploaded. To use hers in a Messages API request, list its `type` and `skill_id` in `container.skills` and include the code execution tool.

The same scope applies to your own uploads, which all members can access too. It also stops at the API: her Skill won't show up on claude.ai. Check cloud platforms for exceptions, because Claude Models on Google Cloud (Anthropic managed) handles access differently.